`POST /v1/organizations/webhooks` can be called from curl to create a Claude API organization webhook endpoint. This beta operation requires the `anthropic-beta` header shown, and it returns `404` until Anthropic turns the feature on for the organization. The example subscribes a URL to two enforcement action event types.

```bash
curl https://api.anthropic.com/v1/organizations/webhooks \
    -H 'Content-Type: application/json' \
    -H 'anthropic-version: 2026-10-21' \
    -H 'anthropic-beta: webhooks-2026-10-07' \
    -H "Authorization: Bearer $ANTHROPIC_API_KEY" \
    -d '{
          "enabled_events": [
            "user_profile.enforcement_action_opened",
            "user_profile.enforcement_action_resolved"
          ],
          "url": "https://example.com/anthropic-webhooks",
          "name": "Enforcement actions"
        }'
```